An agency recruiter wants to reach engineering candidates with a new campaign that mixes emails and LinkedIn touches. She also wants to test two versions of her opening message, send on a set timetable, and choose which mailbox the emails come from.

Reply.io MCP for Claude covers each part of that. The plugin connects her Reply.io account to Claude, and it lets her build an outreach sequence from scratch. A sequence is the series of steps that contacts are enrolled in. Through Claude she can create the sequence, add email steps and LinkedIn steps, add A/B variants for the two openings, set the schedule, and set the sending accounts. The plugin's tools include `reply_add_sequence_steps`, `reply_assign_schedule_to_sequence` and `reply_assign_email_account_to_sequence`. She does not need to open the Reply.io dashboard to put the campaign together.